Priya runs a small volunteer-scheduling app for a food bank. It is already online through Nimbus Land, but after a change it started failing, and she also has to update the database structure and add a new secret key.

The Nimbus Land plugin's Claude marketplace listing says Claude keeps an app running after deployment. Claude checks status and reads logs, errors and build logs, which is how it can look into the failure. It sets environment variables, the configuration values an app reads when it runs, and secret values stay masked. It also rebuilds the app and runs one-off commands such as migrations, which change a database's structure. Priya can ask Claude for each of these steps in turn.